**Removing leftover Claude Code sandbox mask files with `rm`**

`rm` in your shell is how you delete leftover sandbox mask files, the 0-byte read-only placeholders that `claude doctor` lists on Linux and WSL2. Do it only after every Claude Code session that can write there has quit and the commands they left running have finished.

```text
rm <path>
```

Confirm if `rm` asks about a write-protected file. The warning names at most three files and counts the others, so run `claude doctor` again in the folder where you saw it to get the next ones.